Blackthorn Forge MCP, the MCP server that links Claude to a Salesforce org running Blackthorn Events, comes with two claims from Blackthorn about credentials. The first is that Claude never sees the user's Salesforce password. The second is that refresh tokens are encrypted at rest, meaning while they are stored. The connection itself is made with Salesforce OAuth 2.0 + PKCE.